**How many times will the Anthropic SDK retry a throttled fast mode call, and can I raise it to five?**

Up to two times by default, and yes, the count is configurable. When a Claude request with `speed: "fast"` gets a `429` rate limit error, the SDK retries it automatically. In Python the option is `max_retries`:

```python
client = anthropic.Anthropic()

message = client.with_options(max_retries=5).messages.create(
    model="claude-opus-5-5",
    max_tokens=1024,
    speed="fast",
    messages=[{"role": "user", "content": "Draft a commit message"}],
)
```

The other SDKs spell the setting differently:

| Language | Setting |
| --- | --- |
| TypeScript, PHP | `maxRetries` |
| Java | `.maxRetries()` |
| C# | `MaxRetries` |
| Go | `option.WithMaxRetries()` |
| Rust | `.max_retries()` |

Before each retry, the SDK waits for the delay given in the `retry-after` header.